# Field guide to `inference_data_privacy` when detaching an EFS bucket

Enterprise Frontier Safeguards (EFS), in beta on Claude Platform, lets a workspace send data to a customer-owned bucket. Detaching an Amazon S3 bucket through the Admin API touches up to three fields of the workspace's `inference_data_privacy` object.

**`safeguards_storage`.** This field can name your bucket. Giving it type `internal` takes the workspace off EFS. The change is not immediate. After it takes effect, new Sealed Safety Data goes to Anthropic-managed storage, except when the workspace returns to Legacy Zero Data Retention (ZDR).

**`transcripts_storage`.** This is the second field that can name your bucket. A full detach sets every field that names the bucket to `{"type": "internal"}`, and a single update can carry both.

**`human_review`.** Type `enabled` switches Anthropic Human Review back on. It belongs in the request because Anthropic might refuse a detach that leaves the review off.

In the Python SDK, for a workspace where both storage fields name the bucket:

```python
import anthropic

client = anthropic.Anthropic()

workspace = client.beta.organization.workspaces.update(
    "wrkspc_01JwQvzr7rXLA5AGx3HKfFUJ",
    inference_data_privacy={
        "safeguards_storage": {"type": "internal"},
        "transcripts_storage": {"type": "internal"},
        "human_review": {"type": "enabled"},
    },
    betas=["efs-2026-10-01"],
)

privacy = workspace.inference_data_privacy
if privacy and privacy.safeguards_storage:
    print(f"safeguards_storage: {privacy.safeguards_storage.type}")
```

The printed value is the setting on the returned workspace.

Organization policy can block these values. For a workspace that keeps Sealed Safety Data, the request is refused with `workspace_policy_violation` if the policy demands customer-owned storage, or if it demands that Anthropic Human Review stay off. Edit the policy first and send the update afterward.